While working in an interactive session, Yusuf sees a message when his migration helper starts: it names the model he asked for and a different one being used instead. He hadn't changed the helper's file.

The message comes from Claude Code's handling of an `availableModels` allowlist, a setting that restricts which models are permitted. If the allowlist blocks a subagent's model, Claude Code substitutes another. For a top-level subagent in an interactive session, a notice states both the requested model and its replacement.

To control which model runs, Yusuf changes the blocked value to one the allowlist permits. If the allowlist permits `claude-sonnet-5`, for example, he edits the definition:

```yaml
---
name: migration-helper
description: Drafts database migration steps
model: claude-sonnet-5
---
```